Researching funders and grants, writing proposals, reporting on grants and handling donor and funder relations are the tasks covered by the fundraising skills of Anthropic's Claude for Nonprofits plugin. Staffing and board work sits elsewhere in that plugin. Recruiting board members, answering HR policy questions, onboarding new hires, and preparing job posts and interview guides come under the skill area named "your team".